**Tightening repository rules without blocking the team**

Forty repositories feed the coding sessions at Anneliese's agency, and she has been skimming their committed settings by hand before moving model requests to Amazon Bedrock. Claude Code self-hosted environments (public beta on Team and Enterprise plans) have a runner flag for this. Runners configured for Bedrock or Google Cloud's Agent Platform should start with `--confine-repo-settings enforce`.

That mode refuses sessions on any repository whose committed settings it flags, so enabling it immediately could lock developers out. Anneliese first runs in `warn`, the default mode, reads what it logs, and clears each finding. Then she restarts her runners with enforcement, replacing `<writable-dir>` with a directory of her own:

```bash
claude self-hosted-runner \
  --environment-secret-file /etc/claude/environment-secret \
  --base-dir '<writable-dir>' \
  --confine-repo-settings enforce
```